**Q: First project on the Claude API! I'd love a little activity feed for my coding assistant on Claude Sonnet 5.6, without a wall of internal deliberation. Possible?**

Progress updates do this: they let you show the short notes Claude writes between tool calls and keep its reasoning hidden. On Claude Sonnet 5.6, set `display: "updates"` and send the `thinking-display-updates-2026-08-18` beta. Every `thinking` block with text is then an update, such as this one placed right before a `tool_use` block:

```json
{
  "type": "thinking",
  "thinking": "Tokens in auth.py last an hour. Checking whether session.py refreshes them.",
  "signature": "Es8CCkYICxIM..."
}
```

Render those blocks and show nothing for empty ones. Avoid `display: "summarized"` here, since nothing tells updates from reasoning under it. On Claude Sonnet 5.6, notes longer than a sentence or two are updates, while shorter remarks stay `text` blocks.